Modifying a workspace that already exists is done with a POST to /v1/organizations/workspaces/{workspace_id}. A Go developer using the Anthropic Go SDK (anthropic-sdk-go) makes that request by passing the workspace's ID and an `anthropic.OrganizationWorkspaceUpdateParams` value to `client.Organization.Workspaces.Update`. What comes back is an `*anthropic.Workspace` together with an `error`. Below, `workspaceID` is a string and `body` holds the update params.

```go
workspace, err := client.Organization.Workspaces.Update(ctx, workspaceID, body)
```